**Why the "Claude with Amazon Bedrock" chatbot has a client and a server**

The CLI chatbot project in the Claude Academy course "Claude with Amazon Bedrock" implements a Model Context Protocol (MCP) client and an MCP server in a single codebase. It does so purely for educational purposes, so that learners can see how clients and servers interact with each other. This layout differs from common practice: real-world projects typically implement only one of the two components.